After answering questions about every agent, a QA lead wants to know where the answers end up and whether he has to start the run himself.

The launch command of the multi-agent-swarm plugin, reproduced in the command-development skill of Anthropic's plugin-dev plugin for Claude Code, spells out the ending. Once all agent task details have been collected, it tells Claude to:

1. Ask for the project name.
2. Generate the task list in the proper format.
3. Save it to `.daisy/swarm/tasks.md`.
4. Show the user the file path.
5. Proceed with the launch using the generated task list.

So the QA lead has one more thing to supply, the project name. His answers become a task list at `.daisy/swarm/tasks.md`, he is shown that path, and the swarm, meaning the group of agents he defined, is launched from the generated list.